**What is `OfBetaManagedAgentsAgent` for? I found it in some Go session code and can't tell why it's used instead of a simple ID.**

That variant of `anthropic.BetaSessionNewParamsAgentUnion` names an agent together with a version. Claude Managed Agents agents are versioned, and an update that changes one creates a new version. Pointing the variant at an `anthropic.BetaManagedAgentsAgentParams` with both fields makes the session run on exactly that version:

```go
Agent: anthropic.BetaSessionNewParamsAgentUnion{
    OfBetaManagedAgentsAgent: &anthropic.BetaManagedAgentsAgentParams{
        ID:      agent.ID,
        Version: anthropic.Int(agent.Version),
    },
},
```

The simpler alternative, `OfString: anthropic.String(agent.ID)`, passes only the ID. If your project uses Go SDK 2.16.0 or earlier, the field is spelled `OfBetaManagedAgentsAgents`, with a trailing "s".